Getting a JSON reply from `claude-opus-5-6` in the terminal, without writing a program or a cURL request, takes one command in Anthropic's `ant` CLI. The message is given as `{role: user, content: "..."}`, where `role`, `user` and `content` appear unquoted and the question text is in double quotes. The command, which calls the Claude Messages API, is `ant messages create`:

```bash
ant messages create --model claude-opus-5-6 --max-tokens 1000 \
  --message '{role: user, content: "Explain how a heat pump works."}'
```